Connecting to an LLM gateway, the proxy an organization runs in front of the model provider, starts with identifying which Claude Code surface you use. Besides the command line, the surfaces include the VS Code extension, the desktop app, GitHub Actions, the Agent SDK, and cloud ones such as Claude Tag and the web. Variables exported in a shell or written in a settings file are what the Claude Code CLI picks up.